**Q: What is /rsa in Austin Lau's Claude Code setup, and what happens after he types it?**

`/rsa` is a custom slash command that Lau, a growth marketer at Anthropic, created for responsive search ads (RSA), a Google Ads format. Typing it starts his Google Ads copy workflow. As Anthropic's January 2026 article describes it, Claude Code asks for campaign data, existing copy and keywords. It then cross-references those inputs against Agent Skills that Lau also created. The Skills cover three areas: Anthropic's brand tone and voice, product accuracy, and Google Ads RSA best practices.